Every Friday, a support team lead copies ticket notes and last week's report into one enormous message so that Claude has something to work from.

Most of that copying is unnecessary with Claude Tag. Claude can read the channel, search the workspace, and use the connections or attached files of that channel. The request only needs to point at the inputs she wants used, such as this week's escalation threads and the spreadsheet attached on Monday. An example of a good result is worth including too: she can link it, paste it, or tell Claude where to find it.

```
@Claude draft this week's support report from the escalation threads in this channel and Monday's attached spreadsheet. Match the format of last Friday's report, posted in this channel.
```